Maintaining a list of backup models is a chore the developer of a lab-safety training chatbot would like to drop. The bot runs `claude-fable-5-2` from Python and has been sending the beta header `server-side-fallback-2026-06-01`.

The Claude API's beta `fallbacks` parameter, which re-runs a refused request on another model in the same call, comes in two shapes. An array such as `[{"model": "claude-opus-4-8"}]` works with `server-side-fallback-2026-06-01` or `server-side-fallback-2026-07-01`. The scalar `"default"` works only with `server-side-fallback-2026-07-01`. Moving to the scalar therefore means changing the header as well:

```python
response = client.beta.messages.create(
    model="claude-fable-5-2",
    max_tokens=16000,
    betas=["server-side-fallback-2026-07-01"],
    fallbacks="default",
    messages=[{"role": "user", "content": "..."}],
)
```

Neither shape is accepted by the Batches API or available on Amazon Bedrock, Vertex AI or Microsoft Foundry, and the docs don't list the parameter for Claude Platform on AWS.